Searching is only part of the tool list for one Claude travel plugin. Seven further tools sit alongside its search tools: `create_booking_intent`, `preview_booking_change`, `request_booking_change` and `cancel_booking`, whose names refer to bookings, plus `get_updates`, `get_capabilities` and `message_autonomad`. The plugin that provides them is AUTONOMAD, listed in the Claude marketplace for booking and changing flights, hotels and tours.